Tuesday's job at a drone-mapping firm hit rate limits, gave up on one organization, and wiped the pending mismatch that it had noted on Monday. On Wednesday the same mismatch appeared as brand new.

The Compliance API's Security posture check treats Tuesday as a run on which that organization was not read. Two situations produce this. The Security posture endpoint returns a 404 on every run for an organization that it does not serve. Calls can also keep failing after the job has paced them, handled 429 responses, and used up its retries.

A failed call is not a change in the results. A Look into verdict normally needs the next run that reads the organization to show it again, and an unread run neither counts toward that wait nor restarts it. Monday's mismatch should stay pending through Tuesday, and Wednesday's sighting is the one to act on.